`PreModelSwitch` and `PostModelSwitch` are Claude Code hook events that run before a requested model switch and after the session's model changes. Their `matcher` is evaluated against the canonical name of the model being switched to, which Claude Code derives from the `to_model` field. Example values are `claude-opus-5`, `claude-opus-4-6|claude-opus-5`, and `.*opus.*`.

```json
{
  "hooks": {
    "PreModelSwitch": [
      {
        "matcher": "claude-opus-4-6|claude-opus-5",
        "hooks": [
          { "type": "command", "command": "/path/to/before-switch.sh" }
        ]
      }
    ]
  }
}
```